**`KillMode=control-group` and the orchestrator's hooks**

`KillMode=control-group` is systemd's default, and it is a risk for the Claude Code self-hosted runner orchestrator, the process that runs `spawn-runner` hooks to start on-demand runners. Under that mode the hooks get `SIGTERM` along with the orchestrator, so a hook can die before it submits its workload. The supervisor should send a single `SIGTERM` to the orchestrator process alone, because a second one cuts short the wait set by `--shutdown-drain-sec` (v2.1.299 or later). Check how the hook starts runners before changing `KillMode`. Self-hosted environments are in public beta on Team and Enterprise plans.